monday can be bought through the Claude Marketplace, where it is listed as an AI workspace powered by Claude. A customer that has an existing Anthropic commitment can apply that commitment to the purchase. The listing carries a "Request to buy" option and invites organizations to contact the team to find the right path for them.